**I've got a one-off manual entry for $120K. Going by the journal-entry-prep skill in Anthropic's finance plugin, does that have to go all the way up to the CFO?**

No, the controller would approve it. The typical approval matrix in the journal-entry-prep skill splits non-recurring or manual journal entries into three bands. Under $50K, the approver is the accounting manager. From $50K to $250K, it is the controller. Over $250K, the entry goes to the CFO or VP Finance. At $120K, yours falls in the middle band. Check your own company's figures before relying on these, because the skill says thresholds should be set according to each organization's materiality and risk tolerance.